On-demand compaction (Claude API beta `compact-2026-09-04`) summarizes earlier messages when a request includes `"compaction": {"type": "summarize"}`. Three settings can't accompany that field: `output_config.format`, `stop_sequences`, and a `tool_choice` whose type is `any` or `tool`. The API rejects a compaction request that has any of them, so leave them out even if the conversation's regular requests use them.